Developers whose organization lacks a Team or Enterprise plan can't use Code Review, the feature that has Claude review GitHub pull requests, but they can still get a review from Claude. The route that is open on every plan goes through Claude Code. Inside a Claude Code session, the developer runs this command:

```
/code-review
```